A solo attorney's bakery client forwards a serious letter about its shop name. Nothing is open for this dispute yet, and the attorney wants somewhere to keep the memo and later decisions, though she hasn't settled whether to open a file.

The `/ip-legal:cease-desist` skill in the ip-legal plugin of Anthropic's claude-for-legal repository addresses this when it hands off after triaging an incoming cease-and-desist letter. Two conditions apply: no matter exists, and the matter is material. If both hold, the skill tells Claude to offer this command, pre-populated:

```
/ip-legal:matter-workspace new <slug>
```

Here `<slug>` is a placeholder for the matter's slug. It is an offer only. The skill lists making the matter-creation call among the things it does not do: "Surfaces the recommendation; user decides." The attorney can accept the command or decline it.